`/spec-to-backlog` is one of the skills in Atlassian MCP, the Claude marketplace plugin linking Claude Code to Atlassian Cloud. Its input is a Confluence spec, meaning a specification document kept in Confluence, and its output is a structured Jira backlog. The skill thus involves two Atlassian products in a single conversion.

```
/spec-to-backlog
```